Configuring a fresh virtual machine to execute a real-estate listing agent's commands, a developer is about to copy over his whole shell profile, including the key that his own code uses to call the agent server.

That key is the server API key, and it should be kept off machines that run workers. A worker for a self-hosted Claude Managed Agents server, meaning the process that runs the agent's tools, takes its settings from three variables that the admin command `cma-server-admin bootstrap` prints:

```bash
export ANTHROPIC_BASE_URL='http://127.0.0.1:8400'
export ANTHROPIC_ENVIRONMENT_ID='env_...'
export ANTHROPIC_ENVIRONMENT_KEY='sk-ant-oat01-...'
```

They give the server's address, the environment that the worker serves, and that environment's key. The address above applies on the quickstart stack's machine, and a worker elsewhere uses the `https` address of the server's TLS proxy.

He should also check what else the virtual machine holds. Workers belong in a container or VM with nothing that needs protecting.